Twice a year, the developer of a restaurant inventory app edits a UTC cron line by hand so that the evening stock-check agent keeps running at 8 PM in New York. When he forgets, the check lands an hour off.

Claude Managed Agents removes that chore. A scheduled deployment (beta header `managed-agents-2026-04-01`) starts an agent session on a cron schedule, and it matches literal wall-clock time in the IANA timezone that the schedule names. He passes this as the deployment's `schedule`:

```json
{
  "type": "cron",
  "expression": "0 20 * * *",
  "timezone": "America/New_York"
}
```

That schedule fires at 8:00 PM local time whether New York is on EST or EDT, with no seasonal edit. Wall-clock matching has an edge only for times that vanish or repeat on a clock-change day, in the 1-3AM local window, and 8 PM is well outside it.